**Q: Half my MCP servers show as failed in Claude Code this morning. Do I really have to reconnect each one from the menu?**

No. Type this at the Claude Code prompt:

```
/mcp reconnect all
```

It retries every MCP (Model Context Protocol) server that failed or needs authentication, so one command covers both groups. Two conditions apply. You need an interactive terminal session, because this is a slash command entered at the Claude Code prompt, and you need Claude Code v2.1.284 or later. If you only want to retry one server, you can still open `/mcp` and reconnect it there.